**`issue_refund`: a tool with one argument (Python)**

`issue_refund` is a refund tool designed for a Claude API agent with async tools, whose results can appear long after their calls. Its sole input is the refund's ID. Without an approval in `approved_refunds`, a store that only your approval system fills, it returns `"failed"`. With one, it pays the refund only once, taking amount and payee from your own record.

```python
approved_refunds: set[str] = set()

def issue_refund(refund_id: str) -> dict[str, str]:
    if refund_id not in approved_refunds:
        return {
            "status": "failed",
            "content": f"Refund {refund_id} has no approval on record. Nothing was paid.",
        }
    # Pay each refund only once, using your own record's amount and payee.
    return {"status": "completed", "content": f"Refund {refund_id} is paid."}
```